**Opus 5.6 and `/fast` in Claude Code**

Opus 5.6 has no generally available fast mode in Claude Code on the Anthropic API, and that includes Claude subscription plans. Fast mode is the configuration that makes a supported model up to 2.5x faster at a higher per-token cost. Selecting Opus 5.6 while fast mode is turned on gives standard-speed responses, although `/fast` continues to display **ON**. Switching to Opus 5.5 restores the faster speed:

```
/model claude-opus-5-5
```